**`CLAUDE_CODE_AUTO_MODE_MODEL` in managed settings**

`CLAUDE_CODE_AUTO_MODE_MODEL` became supported in managed settings with Claude Code 2.1.323. The added support applies to Claude Desktop sessions that run on third-party providers. It comes with a timing condition: it takes effect only once Claude Desktop includes version 2.1.323 of Claude Code, so a Claude Desktop build that does not yet include that version does not have it.